**Q: Knowledge-wiki quickstart printed that a session wasn't archived. Safe to ignore?**

Don't ignore it; archive the session by hand. In the knowledge-wiki quickstart from anthropics/claude-quickstarts, the build runs as one Managed Agents session, and the "Run the build" cell normally archives that session when it cleans up after a kernel interrupt. When the cell reports that a session was not archived, the run may still be open, and an open run keeps spending until it reaches the budget. The build session carries the notebook's `BUDGET_USD` as a cap, so the spending is bounded, but a run left open can use up that budget.